**My plugin's agent file is written, frontmatter, prompt and all. Am I finished, or is there more to do?**

Three steps remain, according to the workflow in the agent-development skill of the plugin-dev toolkit for Claude Code plugins (anthropics/claude-plugins-official). First, validate the agent with `scripts/validate-agent.sh`, the utility script that checks an agent file's structure. Next, test its triggering with real scenarios, meaning you confirm that Claude loads the agent in the situations it was written for. The last step is to document the agent in the plugin's README. These are steps 7, 8 and 9 of the skill's nine-step workflow, and they follow the step where trigger scenarios are named and detailed.